# Role Description: The Analyzer in a Claude Eval Hill-Climbing Loop

**Context.** A hill-climbing loop improves a Claude-powered app in rounds: run a fixed eval, study the failures, make a change, rerun. The analyzer studies the failures and proposes each change.

**Inputs.** The analyzer reads the train split only. The test split is held out to produce the headline score, so its transcripts stay closed and its cases must not influence any proposal. Once that wall is breached, an overfit improvement cannot be distinguished from a real one.

**Each proposal must:**

- cite the traces that prompted it, so the evidence can be checked;
- put a description of the failing *behavior* into the prompt, never the pasted *content* of the failed cases;
- be scaled to the number of cases that exhibit the behavior.

**Principal hazard.** One memorable failure can tempt the analyzer to reorganize the entire prompt around it. That kind of overgeneralization is the most common way to make the score go down. For example, a single odd answer among many train cases of a recipe assistant does not justify a new prompt structure.

**Record-keeping.** When the analyzer (also called the proposer) runs as its own long-lived session, its working material belongs under the flow directory, which holds the loop's files. That material is the set of traces and scores it received, plus its rationale for every change. If the loop is interrupted, these records allow the proposer to be reconstructed, whereas saved scores recover only the numbers.